**Q: Signed in via identity provider on Bedrock. Create agent is refused, and so is list agents. How do I get an agent to use?**

Get its ID from a caller that signs in as an IAM role. With Claude Managed Agents on Amazon Bedrock (beta API), a caller signed in through an identity provider (`person_actor`) can be refused every agent operation, including create agent and list agents.

The agent you need must have an `execution_identity`, the IAM role your session will run as, and only a caller that signs in as an IAM role can create it and pass you the ID. You then call `POST /anthropic/v1/sessions` with only that ID in `agent`, leaving out `execution_identity` and `role_arn`, since a request from you that holds either one fails.